**Several agents share one session in my setup. How do I isolate a single thread and find out which model it ran on?**

Two parts of the Claude Console session viewer handle this for multiagent Claude Managed Agents sessions (beta). The timeline minimap, a zoomable overview of activity over time, draws one lane for each thread, and selecting a lane switches the view to that thread.

For the model, open the Inspector side panel and go to the **Threads** tab. It lists every thread with its status, context size, and cost. Select a thread there to see details such as its agent, model, context usage, and cost. The viewer is open to Developers and Admins only.